**Where the tool map comes from, and when to refresh it**

A new site reliability engineer, Tomás, has just connected a different log tool to his team's incident channel. He notices that the file listing the team's tools still shows the old one, and he asks who wrote it and how it gets updated.

In Anthropic's On-Call Kit (anthropics/oncall-kit), that file is `STACK.md`, which maps capabilities such as `logs` to real tool connections. It is generated by `oncall-setup` during Phase 0, called Discover, from the template `templates/STACK.md`. The template's opening comment gives the rule: "Regenerate when connections change."

The kit's skills, the markdown files that tell Claude how to do each job, refer only to capabilities and rely on `STACK.md` to bind them to tools. Because the connection has changed, Tomás should regenerate `STACK.md` so that the `logs` row reflects the new tool.